The Anthropic Terraform provider manages resources for Claude Managed Agents on Amazon Bedrock once its block has `platform = "bedrock"`, but two kinds of object are outside what it creates there: IAM roles and Amazon Bedrock projects. Writing a `proj_` ID in `workspace_id` only names a project to work in. It doesn't bring that project into being, and the provider doesn't test whether the project exists.